A reminder to remove debugging statements before committing does not have to halt the work. With the settings below, a file edit matching console.log(, debugger; or print( shows Claude the reminder, and Claude remains free to continue:

```markdown
event: file
pattern: console\.log\(|debugger;|print\(
action: warn
```

The value `warn` is what lets the operation go through. In the README of Anthropic's hookify plugin, this example rule is named `warn-debug-code`.